# How to Fix Container, Path and Resume Problems in an nf-core Run

These steps follow the troubleshooting reference of the nextflow-development skill, which belongs to the bio-research plugin in Anthropic's knowledge-work-plugins repository. In the commands, `<pipeline>` stands for the name of the nf-core pipeline and `...` for the remaining options.

**1. Switch to Singularity where Docker is absent.** On a high-performance computing (HPC) system without Docker, run the pipeline's containers with Singularity:

```bash
nextflow run nf-core/<pipeline> -profile singularity ...
```

**2. Set up the Singularity cache.** If Singularity has cache issues, point the cache variable at a directory and create that directory:

```bash
export NXF_SINGULARITY_CACHEDIR="$HOME/.singularity/cache"
mkdir -p $NXF_SINGULARITY_CACHEDIR
```

**3. Handle a failed container pull.** Check network connectivity, and try `-profile singularity` in place of Docker. For offline work, download the pipeline at a given version:

```bash
nf-core download <pipeline> -r <version>
```

**4. Resolve "No such file" errors.** Write absolute paths in the samplesheet, the file that lists the run's inputs, and confirm that each file exists with `ls /path/to/file`.

**5. Look for the work directory when resume is not working.** Run `ls -la work/` to check that `work/` exists.

**6. Force a clean restart if needed.** The commands below delete the work directory and the `.nextflow*` files and then run the pipeline again. This loses the cache.

```bash
rm -rf work/ .nextflow*
nextflow run nf-core/<pipeline> ...
```